**Connect storage: where it is and how it varies by platform**

**Connect storage** starts a Google Cloud bucket connection for Enterprise Frontier Safeguards (EFS, beta). Open the Claude Console's Data retention page (platform.claude.com/data-controls/retention) in the Anthropic organization whose workspaces will use the bucket, and select **Organization**. On Claude Platform, choose **Google Cloud Storage**. On Claude Models on Google Cloud (Anthropic managed), no provider is requested and the project number is prefilled; otherwise you're in the wrong organization and should open the Console from that project. Contact your Anthropic account team if the button is missing or unavailable, or if **Google Cloud Storage** shows **Not available yet**.